**Q: I need bitrate, jitter and loss numbers for a diagnostics panel in a Zoom Video SDK for Web app. Where do they come from?**

They arrive through `video-statistic-data-change` and `audio-statistic-data-change`, which fire when video or audio statistics change. The numbers sit in a nested `data` object. Both include `encoding`, `bitrate`, `avg_loss`, `max_loss`, `jitter` and `rtt`; video adds `width`, `height` and `fps`, and audio adds `sample_rate`. In the video payload, `encoding` is true for send and false for receive. The partner-built Zoom plugin for Claude lists these shapes in its events reference:

```typescript
client.on('video-statistic-data-change', (payload: {
  type: 'VIDEO_QOS_DATA';
  data: {
    encoding: boolean;  // true=send, false=receive
    width: number;
    height: number;
    fps: number;
    bitrate: number;
    avg_loss: number;
    max_loss: number;
    jitter: number;
    rtt: number;
  };
}) => {});

client.on('audio-statistic-data-change', (payload: {
  type: 'AUDIO_QOS_DATA';
  data: {
    encoding: boolean;
    bitrate: number;
    avg_loss: number;
    max_loss: number;
    jitter: number;
    rtt: number;
    sample_rate: number;
  };
}) => {});
```